**I thought every 5xx from the Claude API gets retried by the Ruby SDK, yet one response wasn't. It had `x-should-retry: false` on it. Bug?**

That's intended behavior. The status code isn't the last word: whenever a response includes an `x-should-retry` header, with the value `true` or `false`, the Anthropic Ruby SDK follows the header instead of the status. A 5xx server error is normally retried, but `false` overrides that.

A separate header governs timing. Between attempts, the SDK waits for as long as `retry-after` says, or otherwise uses a short exponential backoff, meaning that the pauses grow from one attempt to the next.